Two developers on a theater ticketing assistant, built on Claude Haiku 5.5, disagree about its prompt. One version repeats the exchange policy three times and recounts the venue's history. The other says just "handle seat questions" and never explains that "the gods" means the upper balcony.

Neither version is right for the Claude API. To lower latency, a prompt should be clear but concise: it conveys the intent and drops unnecessary details and redundant information, because fewer tokens mean a faster response. Trimming has a limit, though. Claude models, Claude Haiku 5.5 included, lack context on your use case and might not make the intended inferences when instructions are unclear.

The prompt to ship states the exchange policy once, leaves out the history, and keeps the sentence that defines the balcony nickname.